"The path to an AI-native SDLC," Anthropic's article of December 17, 2026, recommends three starting points for an eval set (test cases that define correct results for a team): incidents, reverts and fix-forwards; bugs that review missed; and review comments that found real problems. It advises using a small sample as the first eval set, testing Claude's work against the team's own code and reviewers, and keeping the step short.